An IT administrator at a game studio wants developers to use Jira from Claude while the art team uses only Google Drive. She searches the list of built-in feature switches in the role editor and finds nothing about either app.

On Claude Enterprise plans, this is handled by connector permissions on custom roles. Capabilities cover Claude's built-in features. Connectors are the apps and services connected to the organization, such as Slack, Google Drive, or Jira, and connector permissions control which of them, and which tools on them, a role can use.

She sets them on the Connectors tab of the role editor, next to the Capabilities and Permissions tabs. They apply only to members whose role is set to "Custom," so both teams need that role setting for her choices to take effect.